To see what speed changes do together on a Claude API workload, start with all of them off, then enable those that helped without costing quality or money. Onto that set, add each trade in turn, meaning a change that helped at a cost in quality or money, and likewise each inconclusive "can't tell" change that is still a candidate. Anything sized only from logs stays out of the crossing. These sets make up the combinations of a measured latency search run on an eval.